**Q: I'm writing a switch statement over the reasons an MCP sampling response can end. What's the full list?**

No closed list exists, so include a default branch. The Model Context Protocol (MCP) specification defines four values for the `stopReason` field of a sampling result:

- `"endTurn"`: the participant is yielding the conversation to the other party.
- `"stopSequence"`: generation hit one of the requested `stopSequences`.
- `"maxTokens"`: the token limit was reached.
- `"toolUse"`: the model wants to use one or more tools.

These four are non-exhaustive, and implementations MAY provide their own arbitrary values. The field reports the reason only if it is known. Sampling, the feature that lets servers request completions through clients, is deprecated as of protocol version `2026-07-28`, and new implementations SHOULD NOT adopt it.